**I don't like trusting a repo key blindly. How can I check that the key for the Claude Desktop Linux package is the real one?**

Compare its fingerprint with the published value. This check is optional, and you do it before trusting the signing key for Claude Desktop on Linux (beta). The apt installation steps save the key at `/usr/share/keyrings/claude-desktop-archive-keyring.asc`, so run:

```
gpg --show-keys /usr/share/keyrings/claude-desktop-archive-keyring.asc
```

Then confirm that the fingerprint in the output matches this one:

```
31DD DE24 DDFA B679 F42D 7BD2 BAA9 29FF 1A7E CACE
```